**Q: Kolena connector: how many tools, and what do they cover?**

Twenty. The Kolena connector for Claude, which turns repeated document review into reusable Kolena Agents, lists 20 tools in the Claude marketplace, and every name begins with the prefix `kolena_`. Judging by those names, they span nine areas: agents, folders, prompts, uploads, runs, accounts, workspaces, billing and usage. For example, `kolena_create_agent` belongs to the agent tools, `kolena_create_upload_target` concerns uploads, `kolena_list_runs` concerns runs, and `kolena_get_billing_summary` concerns billing. The shared prefix makes Kolena's tools easy to recognize by name.